Claude Managed Agents (beta), including its event deltas feature for live previews of response text, is not eligible for ZDR (zero data retention). One exception applies: self-hosted Managed Agents under Legacy ZDR. A Managed Agents session is a stateful resource, and its transcript persists until you delete it.